A developer at a logistics company, Adaeze, exposes a route-planning tool on her MCP server. Some plans take a long time to compute, and she would like to reply at once with a ticket that the caller can check later.

SEP-2663, the Model Context Protocol (MCP) Tasks Extension proposal (created 2026-04-27, status Final), fits this need. When a client declares the extension on a `tools/call` request, the server uses its own logic to decide whether to create a task, an asynchronous handle for the work. If it does, it immediately returns a `CreateTaskResult` marked `"resultType": "task"`, with `taskId`, `status`, `createdAt`, `lastUpdatedAt`, `ttlMs` and `pollIntervalMs`:

```json
{
  "jsonrpc": "2.0",
  "id": 2,
  "result": {
    "resultType": "task",
    "taskId": "786512e2-9e0d-44bd-8f29-789f320fe840",
    "status": "working",
    "createdAt": "2025-11-25T10:30:00Z",
    "lastUpdatedAt": "2025-11-25T10:50:00Z",
    "ttlMs": 3600000,
    "pollIntervalMs": 5000
  }
}
```

This shape reflects the design as accepted, and the current MCP specification governs later changes.